To confirm that a missing Windows message loop is what keeps `onAuthenticationReturn()` from firing in a Zoom Meeting SDK for Windows app, add the code below and watch whether the callback suddenly arrives. Its arrival settles the diagnosis.

```cpp
while (!g_authenticated) {
    MSG msg;
    while (PeekMessage(&msg, NULL, 0, 0, PM_REMOVE)) {
        TranslateMessage(&msg);
        DispatchMessage(&msg);
    }
    std::this_thread::sleep_for(std::chrono::milliseconds(100));
}
```

The outer loop pauses for 100 milliseconds between passes. This snippet is the quick test offered by the Zoom plugin in Anthropic's knowledge-work-plugins repository.